**I've been burned by tools that guess from reading code. Does the `preserved-thinking-migration` workflow verify what it finds?**

Yes, it uses the Claude API's own response as the proof. The workflow, a subcommand of `/claude-api`, targets edits to already-sent content that invalidate `thinking` blocks on preserved-thinking models such as Claude Mythos 5.2. It proceeds in four moves:

1. Find which edits your particular harness makes.
2. Prove each one with the API's response.
3. Fix them one at a time.
4. Prove each fix the same way.

A suspected edit is therefore confirmed by the API before it is treated as a break, and a fix is held to the same evidence.